Decision rules in a measured latency search number five, and all are written down ahead of the first comparison of latency changes to a Claude API workload on its eval:

1. The wait and the percentile.
2. What clears the quality bar, with its number.
3. The cost limit per task.
4. What counts as a difference in seconds.
5. How a tie is settled.

Fixing them early means none is chosen after its result has been seen.